# Pull request: add helpers that build image blocks for Claude

**Summary.** Our Python service sends user screenshots to Claude through the Messages API. Each call site used to build its image dictionary by hand, so this change moves that work into two small functions.

```python
def inline_image(media_type, data):
    return {
        "type": "image",
        "source": {"type": "base64", "media_type": media_type, "data": data},
    }

def linked_image(url):
    return {
        "type": "image",
        "source": {"type": "url", "url": url},
    }
```

**Why the signatures differ.** The helpers follow the shapes in Anthropic's vision example. There, a `base64` source holds three fields: `type`, `media_type` and `data`. A `url` source holds two, `type` and `url`, so `linked_image` takes no media type argument.

**Please check the nesting.** The key `type` appears twice in each dictionary, with a different job each time. The outer one labels the content block and is `"image"` in both helpers. The inner one, under `source`, tells the API how the picture is delivered.

**When to call which.** Use `inline_image` when the service holds the encoded data, which then travels in the request itself. Use `linked_image` when the picture has a web address that can be passed along.

**Not in this change.** The API has a third source type, `file`, which refers to an image uploaded earlier through the Files API. We don't upload anything yet, so no helper exists for it.

**Follow-up.** The upload form should restrict what users can attach. Claude reads four media types, `image/jpeg`, `image/png`, `image/gif` and `image/webp`, and every image that we send has to be one of them.